**Do I really have to pass AWS keys into the `AnthropicBedrock` constructor? We have both Python and TypeScript services calling Claude on Amazon Bedrock.**

No, explicit keys are only one of two options. In both languages, `AnthropicBedrock` can also authenticate through the default AWS credential providers, such as the `~/.aws/credentials` file or the `AWS_ACCESS_KEY_ID` and `AWS_SECRET_ACCESS_KEY` environment variables:

```python
from anthropic import AnthropicBedrock

client = AnthropicBedrock(aws_region="us-west-2")
```

If you prefer to pass keys, the Python arguments are `aws_access_key` and `aws_secret_key`, and the TypeScript options are `awsAccessKey` and `awsSecretKey`. For temporary credentials, supply the session token as well, with `aws_session_token` in Python or `awsSessionToken` in TypeScript.